A software-as-a-service (SaaS) product that took 10 days to build, a community spanning multiple cities that was built on MCP integrations, and an advisory pipeline for enterprises make up a set of three projects described as "real builds". They are the stated subject of one Code with Claude London session. The title of that session is "When code is a commodity, what actually matters in product development".